A partner at a small law firm advises several clients on privacy in the same week. He worries that details from one client's file might surface in a draft written for another.

Claude for Legal's `privacy-legal` plugin addresses this with matter workspaces, managed by one command:

```
/privacy-legal:matter-workspace
```

Its options are new, list, switch, close and none. The `matter-workspace` skill isolates each client or matter so that context does not leak across them. The partner can create a workspace for each matter, switch when he moves to another client's work, and close one when it ends. The command is for multi-client private practice only, which fits his firm but not an in-house team.